**Monitoring spec: two fields to record from every Claude API response**

Our dashboard tracks services that run on Claude Sonnet 5.6. It stores two values per response, read here in Python from the response JSON parsed into a dict:

```python
def record(response):
    return {
        "stop": response["stop_reason"],
        "thinking": response["usage"]["output_tokens_details"]["thinking_tokens"],
    }
```

**Panel 1: thinking tokens per model.** Thinking is Claude's reasoning, and it is billed as output. Claude 5 and later models do it by default, whereas some models wait for a request to set `thinking`. A service moved from the second group to the first pays for reasoning with no change to its code. When spend climbs after a model switch, lower effort, and use this panel to set `usage.output_tokens_details.thinking_tokens` from before against the figure from after.

**Panel 2: rate of `max_tokens` stops.** The `max_tokens` limit is a single allowance that reasoning and answer text draw on jointly. A `stop_reason` equal to `max_tokens` says that the two combined ran into it. Limits sized for the answer alone are often too tight once Claude reasons through a hard request. Raise the limit where the reasoning was needed, and lower effort where it wasn't.

**Panel 3: blank summaries, grouped by stop reason.** Claude Sonnet 5.6 and Claude Opus 5.6 can return a thinking block without text even when `display` is `"summarized"`. The stop reason reveals whether a refusal or the output limit interrupted the reasoning. A blank block can also occur in a response that ended normally, so the panel needs a third group, and an alert shouldn't fire on blankness alone.